**Can I ask the Admin API for Claude Academy enrollments that changed between two dates? I passed plain dates like `2026-10-01`.**

You can, but each bound must be a time with a time zone, such as `2026-10-08T18:04:10Z`, and the filters need `order_by=updated_at`. Give the start with `updated_at[gte]` or `updated_at[gt]`, and the end with `updated_at[lte]` or `updated_at[lt]`:

```
GET /v1/organizations/academy/enrollments?order_by=updated_at&updated_at[gte]=2026-10-01T00:00:00Z&updated_at[lt]=2026-10-08T00:00:00Z
```

The start bound is slightly loose: `updated_at[gte]` and `updated_at[gt]` can also return enrollments that last changed a little before the time you gave. If your report needs a strict window, compare each enrollment's `updated_at` with your start time and drop the early ones.